Two editors on a publishing team disagree about when a chapter counts as stuck. One worries after two quiet days, the other after a week, and a forgotten chapter slipped past both of them.

A scheduled digest from Claude Tag settles this when the prompt defines staleness with a number. In the project's Slack channel, one of them posts:

```text
@Claude every weekday at 5pm, post a project digest: what moved today, what's blocked, and what hasn't been touched in three days.
```

"Hasn't been touched in three days" is a measurable threshold. Stalled work then surfaces itself in the digest instead of depending on someone's sense of what counts as stale. A vaguer phrase such as "anything stale" would leave that judgment open.